A data analyst, Noor, runs three Claude Code sessions side by side and wants each one labelled at the bottom of its window. She has seen a label like `my-app-3f` attached to a session and expects her script to receive it, but the value is missing.

Her status line script gets session JSON on stdin, and the `session_name` field in it appears under two conditions only. Either a custom name has been set with the `--name` flag or the `/rename` command, or an AI-generated session title exists. The default display name, such as `my-app-3f`, doesn't populate the field.

For a label she controls, Noor names each session with `--name` or `/rename`, and the custom name takes priority over the generated title. For sessions without either, she falls back to the session identifier:

```bash
jq -r '.session_name // .session_id'
```